**Attaching commits to a Sentry release**

Commits are linked to a Sentry release by including the `commits` or `refs` arrays when the release is created or updated. Posting to the release's `commits/` sub-path does not work, since that path offers GET only. Each `refs` item holds `repository`, `commit` and `previousCommit`, and the creation body also carries `version`, `projects` (slugs) and `dateReleased`. Per the sentry-api skill in Anthropic's claude-tag-plugins repository, creation goes to the organization's `releases/` endpoint:

```
POST /api/0/organizations/{org}/releases/
GET  /api/0/organizations/{org}/releases/{version}/commits/
```